A game studio's tools programmer sees a two-line answer on screen, yet the Claude API reports far more output tokens than two lines could hold. He wants to know how much of the total was reasoning done before the answer.

The reply's `usage` object breaks this out. Thinking tokens are part of the output tokens, and their number is in `usage.output_tokens_details.thinking_tokens`. The Claude Cookbook on latency optimization does not assume the details are present. In Python it fetches them with `getattr(usage, "output_tokens_details", None)` and counts zero thinking tokens when they are absent. Its demo tables print the two figures as "output tokens" and "of which thinking", which shows the thinking count as a share of the output count.

```python
usage = message.usage
details = getattr(usage, "output_tokens_details", None)
thinking_tokens = details.thinking_tokens if details else 0
print(usage.output_tokens, thinking_tokens)
```